**Forum thread: "We're on Microsoft Foundry. Can the commerce plugin build our agent?"**

**Question.** I run engineering for a chain of music venues, and we already call Claude through Microsoft Foundry. I want a storefront assistant based on Claude for commerce, the open-source blueprint for shopping and merchant agents. Does Foundry work, and must I write the agent myself?

**Accepted answer.** Foundry works on two of the blueprint's three paths. The Messages API runtime and the Claude Agent SDK runtime can target Microsoft Foundry, and also the Claude API, Amazon Bedrock, Claude Models on Google Cloud (Google managed), or a gateway of your own. The third path, Claude Managed Agents, runs on the Claude API, so pick one of the first two if you want to stay on Foundry.

You don't have to write the first version unaided. A Claude Code plugin comes with the blueprint, and the repository README has the installation steps. The plugin treats the cloned repository as its reference and builds against your own systems, so clone before you start. Then run:

```text
/scaffold-commerce-agent
```

The command asks about your stack first and plays its plan back to you. After that it scaffolds on the reference packages, producing a shopping agent, a merchant agent, or both.

**Follow-up.** Where do I set the platform, and what do I put for the model ID?

**Reply.** Open the repository's deployment guide. It covers both points: the spot where each path chooses its platform, and the format of model ID expected. One caution is that this blueprint is reference code you fork and adapt. It isn't a hosted service or a supported product.